One month of cloud sessions from two specific organizations is a typical slice to request from the Claude Enterprise Compliance API. The month becomes a pair of RFC 3339 bounds on creation time: `created_at.gte` or `created_at.gt` for the start, `created_at.lt` or `created_at.lte` for the end. The organizations become `organization_ids[]` values, of which `GET /v1/compliance/apps/sessions/remote` accepts at most 500. Without them, the results span all claude.ai organizations readable by the Compliance Access Key.